# Worked Example: Matching a Team's Tools to the Customer Support Plugin

A support team handles tickets in Zendesk, keeps customer records in Salesforce and talks in Slack. It installs the Customer Support plugin from anthropics/knowledge-work-plugins:

```
claude plugin marketplace add anthropics/knowledge-work-plugins
claude plugin install customer-support@knowledge-work-plugins
```

The team's next question is how its three tools line up with the plugin's connectors.

**Reading the notation.** The plugin's files use `~~category` as a placeholder for whichever tool the user has connected in a given category. A reference to `~~support platform` might therefore mean Intercom for one user, Zendesk for another, or any other support tool that has an MCP server.

**Tickets.** In the support platform category, the server that comes included with the plugin is Intercom. Zendesk appears among the other options, alongside Freshdesk and HubSpot Service Hub. With Zendesk connected, `~~support platform` refers to Zendesk for this team.

**Customer records.** HubSpot is the included server for `~~CRM`. Salesforce and Pipedrive are the two other options that the plugin lists, so the team's Salesforce connection fills the CRM placeholder.

**Conversation.** Slack is the included server for `~~chat`, which means that the team's chat tool already matches. Had the team used Microsoft Teams, it would have found that product listed as the other option for chat.

**Result.**

| Placeholder | Team's tool | Status in the plugin |
|---|---|---|
| `~~support platform` | Zendesk | Other option |
| `~~CRM` | Salesforce | Other option |
| `~~chat` | Slack | Included server |

One of the three tools is an included server, and the remaining two are named alternatives in their categories.